**We archived a federation rule last month and now it's gone from the API listing. Was it deleted?**

Its absence from the list is expected. The Claude API's List Federation Rules endpoint (`GET /v1/organizations/federation_rules`, beta organization API) leaves archived rules out by default, because the optional boolean query parameter `include_archived` defaults to false. Set it to true to include archived rules in the results:

```bash
curl "https://api.anthropic.com/v1/organizations/federation_rules?include_archived=true" \
    -H 'anthropic-version: 2026-10-21' \
    -H "Authorization: Bearer $ANTHROPIC_API_KEY"
```

Whatever the variable is called, it has to hold an OAuth access token with the `org:admin` scope, since this endpoint does not accept Admin API keys.